Hana spent years as a technical writer before she began contributing code, and she likes to explain things. Her pull request to the Anthropic SDK for TypeScript puts a note above nearly every line and a six-line paragraph on an internal helper. A reviewer objects, and she wants to know what the standard is.

It is in `REVIEW.md` of the anthropics/anthropic-sdk-typescript repository, in the list of things that reviewers report as Important, as well as functional bugs. Two kinds of comment are named there. The first is a comment that restates the code. The second is a comment that runs past three lines on a symbol that is not public.

Hana deletes the notes that only repeat what the next line already says, and she cuts the helper's paragraph to three lines. The length limit is stated only for symbols that are not public.